**Telling where a Claude Code skill comes from**

An entry in Claude Code's `/` menu written as two names joined by a colon, in the form `server:skill`, is how a skill provided by an MCP server is displayed. Other skills go on appearing under their own names. This naming came with release 2.1.332, whose changelog lists the addition as skills from MCP servers and marks it as beta.